The Modal deployment of the research agent in Anthropic's claude-cookbooks repository has three prerequisite commands:

```bash
pip install modal
modal setup
modal secret create anthropic ANTHROPIC_API_KEY="$ANTHROPIC_API_KEY"
```

The first installs the `modal` package. The second, `modal setup`, opens a browser so the user can authenticate. The third stores the Anthropic API key, read from the `ANTHROPIC_API_KEY` environment variable, in a Modal secret named `anthropic`.